**Driving the commerce shopping agent from your own host**

A host application that wants to run the Claude shopping agent's turn loop itself imports `ShoppingAgentConfig` from `shopping_agent` and `ShoppingAgent` from `shopping_agent_runtime`, passes in its backend, and streams each turn:

```python
from pathlib import Path
from shopping_agent import ShoppingAgentConfig
from shopping_agent_runtime import ShoppingAgent

agent = ShoppingAgent(backend=your_backend, skills_dir=Path("shopping-agent/skills"),
                      config=ShoppingAgentConfig(brand_name="Your Store"))
async for event in agent.stream_turn(messages, session, state):
    ...
```

Anthropic's example verticals are hosts of exactly this kind, and they identify the session through an `X-Session-Id` header. In the commerce-agents repository this arrangement is called the Messages API path, the reference loop among the three ways to run an agent.